**Memory and library in redesigned Claude projects: a comparison**

Anthropic designed its redesigned Claude projects, launched in beta in Claude Code on September 17, 2026, for long-running or agentic workflows. It defines these as work that takes longer than one reply and has more than one part. Two features carry context across such work: a shared memory and a library.

| | Shared memory | Library |
|---|---|---|
| Where the content comes from | Every thread (a part of the project that does the work) adds to it and draws from it. | It collects files that the user adds and artifacts that Claude produces. |
| Benefit Anthropic states | It reduces the need for complex prompt engineering. | It makes relevant materials easier to find and helps new work build on past efforts. |

Anthropic gives three examples of project details that Claude can remember: that the release moved to Friday, why the export was dropped, and who to check in with before touching the billing service. Claude also remembers the user's working and communication style. On request it adjusts how often it checks in, how frequently it starts new threads, or how much detail goes into each update.

Memory and the library build over time, while other context is supplied by the user directly. On starting a project, the user selects a goal along with the repo or context, and Claude opens by suggesting work it can take on right away. The user can also configure the project's cloud environment, connectors, plugins, instructions and model.